**Which messaging channels can a Chatbase agent run on?**

Chatbase, the customer support platform that uses Claude, deploys AI agents across several communication channels so companies can meet customers where they already are. For B2C use, meaning businesses that serve consumers, Anthropic's case study names Instagram, Messenger and WhatsApp. For B2B customers, meaning businesses that serve other businesses, Chatbase offers a Slack integration. The case study also lists web chat among the places where the platform delivers support.